**Our team shares one `.claude/settings.json`, and a few people are on older Claude Code builds. I want no attribution on commits or PRs for anyone. What's safe to put in there?**

Use the object form of the `attribution` setting and switch off each part individually:

```json
{
  "attribution": {
    "commit": "",
    "pr": "",
    "sessionUrl": false
  }
}
```

The empty `commit` and `pr` strings remove the commit trailer and the pull request text, and `sessionUrl: false` drops the session link. Avoid the shorter `"attribution": false` in this shared file. It needs Claude Code v2.1.281 or later, and teammates on earlier versions would have the value rejected and the whole project settings file skipped.